Priya keeps an eye on how many tokens her Claude Code sessions spend on tool descriptions before she has typed anything, and she wonders whether one of the longer ones was ever trimmed. The Workflow tool's description was. Claude Code 2.1.248 reduced its prompt footprint, the space it occupies in the prompt, from 5.7k tokens to about 1k tokens.

The material that came out was the script-writing reference, and it was relocated, not deleted. It now lives in a skill named `workflow-authoring` that comes bundled with Claude Code. For Priya, this means that from 2.1.248 the tool description takes roughly 4.7k fewer tokens, while the reference for writing workflow scripts is still available through the bundled skill.